**Getting a written answer and chart code from one Claude response**

A prose answer and runnable plotting code can come back from the same request if the code is delimited so a program can cut it out. The Claude Cookbook's Python example tells Claude Opus 5.5 to write matplotlib code alongside its answer and to wrap it in `<code>` tags, then slices the response text at those markers:

```python
start_tag = "<code>"
end_tag = "</code>"
start_index = response.find(start_tag)
end_index = response.find(end_tag)
code = response[start_index + len(start_tag) : end_index].strip()
```

Running the result with `exec` outside a sandbox is not good practice, and production systems should use a sandboxed environment. The example, "Using Haiku as a sub-agent" (March 13, 2024), uses `exec` purely as a demo.